# Self-test: five claims about Claude prompt caching with thinking

Each claim concerns the Claude Messages API, where `cache_control` sets a cache breakpoint and thinking blocks hold the reasoning that an application passes back during tool use. Decide whether the claim is true before reading the answer.

**1. "A streaming client has no way to see cache statistics."**
False. When streaming, the `message_start` event holds the `usage` fields `cache_creation_input_tokens`, `cache_read_input_tokens` and `input_tokens`. Without streaming, they appear under `usage` in the response.

**2. "`input_tokens` equals the length of the prompt that was sent."**
False. It counts only tokens after the last breakpoint, which were not read from the cache and did not go into creating an entry. Effective caching usually leaves this number well below the total input, a point that affects how costs and rate limits are interpreted.

**3. "To cache a thinking block, put `cache_control` on it."**
False. Thinking blocks cannot be marked explicitly. They are cached together with the rest of the request content on follow-up calls that carry tool results, typically when an agent returns them to continue a tool-use conversation. No explicit marker is needed for this behavior to occur.

**4. "Cached thinking disappears from usage metrics."**
False. A thinking block read from the cache is counted as input tokens, so cost calculations and token budgets have to allow for it.

**5. "Answering Claude with nothing but tool results keeps the cache valid."**
True. When user messages consist only of tool results, the cache stays valid. User content of any other kind is a separate case whose outcome depends on the model.